**Briefing: the Outcome in Claude Managed Agents**

**What it is.** An Outcome tells a Claude Managed Agent what a finished job looks like. As the launch-your-agent skill (repository anthropics/launch-your-agent) maps it, an Outcome consists of a `description`, a rubric, a grader and a bound on iterations named `max_iterations`. The skill's starting point is a text rubric with `max_iterations: 3`.

**Where it sits in the architecture.** The skill credits Anthropic's engineering blog with a framing in three parts. The brain is the model and its harness, covering the system prompt, decision logic and tool routing. The hands are the sandboxed environment where execution happens. The session is the persistent log of every event. According to the skill, the Outcome grader is the thing Claude Managed Agents supplies beyond those three.

**How the skill stores it.** Since the grader is its own element, the build kit gives `outcome.md` and the `evals/` folder first-class status and does not reduce them to prompt text. The Outcome lands in three files: `outcome.md`, `first_prompt.txt` and `kickoff.json`. Its content comes from two interview topics, what "done" means and what evidence shows it.

**How it reaches the agent.** The Outcome is delivered as an event of type `user.define_outcome`. Events are the channel for kickoff, steering, interrupts and confirmations, and they are sent to a session with this call:

```
POST /sessions/:id/events
```

**How a run is watched.** Progress arrives over an SSE stream, and `LAUNCH.md` includes a watch section for it. The skill does not put a live view on its overview page, `agent-overview.html`; that view remains in the Console.